A hotel housekeeping coordinator app has its own flat Go struct for a Slack login: server address, token, expiry and several renewal details. The developer must map those onto what Claude Managed Agents accepts when a new credential is added to a vault, its credential store.

The target type is `anthropic.BetaManagedAgentsMCPOAuthCreateParams`, and it has two levels:

```go
OfMCPOAuth: &anthropic.BetaManagedAgentsMCPOAuthCreateParams{
    MCPServerURL: "https://mcp.slack.com/mcp",
    AccessToken:  "xoxp-...",
    ExpiresAt:    anthropic.Time(time.Date(2026, time.April, 15, 0, 0, 0, 0, time.UTC)),
    Refresh: anthropic.BetaManagedAgentsMCPOAuthRefreshParams{
        TokenEndpoint: "https://slack.com/api/oauth.v2.access",
        ClientID:      "1234567890.0987654321",
        Scope:         anthropic.String("channels:read chat:write"),
        RefreshToken:  "xoxe-1-...",
        TokenEndpointAuth: anthropic.BetaManagedAgentsMCPOAuthRefreshParamsTokenEndpointAuthUnion{
            OfClientSecretPost: &anthropic.BetaManagedAgentsTokenEndpointAuthPostParam{
                ClientSecret: "abc123...",
            },
        },
    },
},
```

At the top, `MCPServerURL` and `AccessToken` are plain strings and `ExpiresAt` uses `anthropic.Time`. The nested `Refresh` groups five fields: `TokenEndpoint`, `ClientID`, `Scope`, `RefreshToken` and `TokenEndpointAuth`. This value goes in the `Auth` union passed to `client.Beta.Vaults.Credentials.New`.